**Q: I'm new to Zoom's video management APIs. How are the classic OAuth scopes for them organized?**

The classic OAuth scopes reference in the Zoom plugin for Claude (part of Anthropic's knowledge-work-plugins repository) puts four scope families under Zoom Video Management, and they don't all offer the same access levels:

| Family | Read | Write |
|---|---|---|
| `video_mgmt_channels` | yes | yes |
| `video_mgmt_playlists` | yes | yes |
| `video_mgmt_file` | no | yes |
| `video_mgmt_videos` | yes | no |

Channels and playlists can therefore be both viewed and managed, files have only a write scope, and videos have only a read scope. Every one of these scopes also comes in an `:admin` variant, such as `video_mgmt_playlists:read:admin`, and the reference lists the same associated APIs for the variant as for the base scope.